**Which type in the Anthropic Rust SDK runs my tools for Claude automatically? I have a weather lookup function and want to just register it.**

No such type exists. A tool runner is a helper that drives the tool-use cycle for you, and the Rust SDK for the Claude API (the `anthropic` crate, currently in beta) doesn't ship one. You can still use tools from Rust, but the loop is yours to write: send the request, run your weather function when Claude asks for it, return the result in a further request, and repeat until Claude gives its final answer.

One caution for that manual loop: when you append replies to the conversation with `add_message`, skip any reply that is empty, refused or cut off in a tool call.